The `auto_archive_newsletters` listener, a TypeScript example script in the email-agent demo of Anthropic's claude-agent-sdk-demos repository, takes three steps once it recognizes a newsletter. It archives the email, marks it as read and sends a notification with `priority: "low"`. All three are methods on `context`, the `ListenerContext` passed to the handler. The notification is optional, and deleting it gives silent archiving.

```typescript
await context.archiveEmail(email.messageId);
await context.markAsRead(email.messageId);

// Optional notification (or remove for silent archiving)
await context.notify(`📦 Auto-archived newsletter: "${email.subject}"`, {
  priority: "low"
});
```